Four jobs sit on a hotel group's purchasing lead's desk this week: a fresh offer from a laundry service, a linen contract that is about to expire, two rival booking tools, and a cost summary due before procurement signs off. He wonders whether one tool can handle all of them.

The `/vendor-review` skill in Anthropic's Operations plugin (repository anthropics/knowledge-work-plugins) lists these four situations as its intended uses. It is meant for reviewing a new vendor proposal, for deciding whether to renew or replace a contract, and for comparing two vendors side-by-side. The fourth use is building a total cost of ownership (TCO) breakdown, which counts more than license fees, together with negotiation points ahead of procurement sign-off. He can run `/vendor-review` once per job, giving the vendor name or proposal each time and saying which situation applies.